**WebRTC mode in the Zoom Video SDK for Web**

WebRTC mode is turned on by including `webrtc: true` in the options passed to `client.init` in the Zoom Video SDK for Web. The Zoom plugin's reference describes it as direct peer-to-peer streaming with HD video support, and lists two benefits: up to 1080p HD video and improved performance for direct streaming.

```javascript
await client.init('en-US', 'Global', {
  patchJsMedia: true,
  webrtc: true  // Enable WebRTC mode
});
```